**Claude told my user that the inventory lookup had failed, but I never wrote code to report that. How did it find out?**

The tool runner in Anthropic's SDKs (a beta helper that runs the tool loop for you) told it. When one of your tools throws, the runner catches the exception and, by default, sends Claude a tool result flagged `is_error: true`, which gives Claude the chance to respond appropriately.

What travels in that result is limited to the exception's message. The Python SDK includes the exception's type along with the message. The full stack trace is never part of the tool result, so Claude knows what your error message said and doesn't see the traceback behind it.